Spreadsheets in .xlsx or .xls format, CSV tables, JSON and XML data, pictures in JPEG, PNG, GIF, or WebP, and text files such as .txt, .md, and .py are among the inputs Claude can process with code on the Claude API. A developer uploads them through the Files API, and the processing happens in the Python environment of the code execution tool.